**One profile per customer, or one in total, for EFS?**

*We have a few hundred business customers behind a single product on Claude Platform. Before I script the creation of hundreds of user profiles for Enterprise Frontier Safeguards, is there any way around it?*

There is, if two conditions hold. Enterprise Frontier Safeguards (EFS) lets one user profile cover your whole application when you answer No to the question about your end users and you hold the key and bucket yourself. That profile must be approved for your whole application, and you must use it only with that key and bucket. This applies to Claude Platform. On a cloud platform, including Claude Platform on AWS, ask your account team before you create any user profiles.